**I thought plugin skills in Claude Cowork were fixed. Am I stuck with /pipeline-review as it ships?**

No. A plugin skill such as `/pipeline-review` from the Sales plugin is a starting point. You can customize it with your own practices and expertise, or save the work you've just done as a skill of your own. Both happen in conversation with Claude Cowork, using a prompt like this:

```
Make what we've done in this task so far into a skill, or edit the /pipeline-review skill with my feedback.
```

It takes a few minutes of conversation, and from then on the skill runs with your standards, such as your stage criteria, at-risk thresholds and review doc format.